Several conditions keep a user from picking between Stable and Latest updates, even though no plan excludes the choice. Linux and Microsoft Store installs don't have it. A Mac or Windows version older than 4.29.0 must be updated first. If IT has applied any Claude policy to the computer, the option is hidden and updates follow Stable, whatever the user selected before. Running the app on a cloud provider hides it too, and there IT decides the channel. The option in question is Release channel in Claude Desktop.